A data journalist, Rafael, has spent an afternoon working out a scraping plan with Claude Code. He wants to split off and explore an alternative, so he runs `/fork`, and the command answers that the conversation `isn't being saved`. He starts highlighting the terminal text by hand to paste it into a notes file.

Claude Code has a command for that job. Running `/export` keeps a copy of the conversation:

```
/export
```

The same advice applies whichever command raised the notice. When a command such as `/branch` or `/fork` reports that the conversation `isn't being saved`, `/export` is the way to keep a copy. Rafael drops the manual copying and runs `/export`.